**Q: I run newer Minecraft servers all the time. For the Agent Battle bot, I can just change the version in the launch script and leave everything else alone, yes?**

Usually not. The Agent Battle bot server in anthropics/cwc-workshops pins the Minecraft server version to 1.20.4 in `server.sh`, the script that downloads and launches the server. That version was chosen to match what mineflayer 4.20.x supports cleanly; mineflayer is what the bot in `bot.js` is built on, and the README calls 4.20.x its current version. The README warns that bumping the Minecraft version "usually means bumping mineflayer too," so plan on changing both rather than `server.sh` alone.